**Q: My `quickdesign spy add` call came back with a 409. Does that mean the brand is already in there under some other name?**

Yes. QuickDesign's backend checks for duplicates by `facebook_page_id` before adding a brand to Spy Brands, its competitor ad library. A 409 means that Facebook page is already indexed, for example under a different name or spelling than the one you searched for. The response carries the existing `brandId`, and the QuickDesign CLI shows that ID in stderr. The QuickDesign skill tells Claude not to force the add when this happens. Claude is meant to switch straight to the existing ID and carry on, without asking you again.